**`managed.policies` ordering in the Claude apps gateway**

`managed.policies` in `gateway.yaml` lists specific groups first and the `match: {}` catch-all last. This example limits contractors to Sonnet 4.6 and denies them two tools:

```yaml
managed:
  policies:
    - match: { groups: [eng-contractors] }
      cli:
        availableModels: [claude-sonnet-4-6]
        permissions: { deny: ["WebFetch", "WebSearch"] }
    - match: {}
      cli:
        availableModels: [claude-opus-4-8, claude-sonnet-4-6, claude-haiku-4-5]
        enforceAvailableModels: true
```

`enforceAvailableModels: true` makes the Default option in Claude Code's `/model` resolve inside each policy's list. It is set once in the catch-all, and the `eng-contractors` policy inherits it.